**Surely group settings can only add access, never lower it?**

*In most permission systems I've run, the stronger of the org rule and the group rule applies. Same for Claude Enterprise plugin installation settings?*

Not here. For an organization-owned plugin, a group's setting replaces the organization-wide value for that group's members, and it does so even when it is the weaker one. Suppose the organization-wide value is `required` (installed, not removable) and a Pilot group holds `available` (installable on request). Pilot members get `available`.

This matters when a pilot finishes, because a leftover group setting keeps overriding the rollout. Use the Plugins API in this order: set the organization-wide value with `POST /v1/organizations/plugins/{plugin_id}/installation_settings/{target}`, then remove the group's setting with `DELETE` on the same path pattern.